**Q: Our failover path retries a Claude Mythos 5.1 conversation on an older model. Does the earlier reasoning carry over, and how would I know?**

It does not carry over. As of September 1, 2026, thinking blocks from Claude Fable 5.1 and Claude Mythos 5.1 were preserved across turns only for the model that produced them or a newer one. When such a block is replayed to an earlier model, the Claude API drops it, so your older model continues without that reasoning.

To see this happen, send the `thinking-binding-controls-2026-08-01` beta header. Dropped blocks are then reported in a response field named `input_transformations`, which your failover code can log.